**Organization plugin skills in Chat (Claude Desktop v1.44121.4)**

Chat support for skills from organization-provided plugins arrived in Claude Desktop v1.44121.4, released 2026-09-02, as a change for third-party (3P) deployments. Skills contained in plugins that an organization supplied became usable in Chat. The release also let Chat-only users see those plugins and manage them under Customize, the same way Cowork already allowed. The General, Code and Cowork areas of v1.44121.4 had no user-facing changes.